**We run several replicas of the self-hosted Agent Proxy. `kubectl rollout status` printed its success message, so can I start testing right away?**

There is one more step before testing. Following the success message, run `kubectl get pods` in the same namespace as the Agent Proxy's Deployment and look at the list. Hold off on checking the proxy while any pod shows `Terminating`, and begin once none does. Because your Deployment has several replicas, check each pod by name instead of running a single check for the whole set.